**Build first, then lead**

A leader cannot direct a change that they have not personally felt, and so a chief executive starting an AI transformation should begin by building something. This was the opening recommendation from Canto CEO Wain Kellum to fellow CEOs, given in a "Voice of the CEO" interview with Anthropic about his digital asset management company's work with Claude. His exact words were "Start by becoming a builder yourself, because you can't lead a change you haven't felt."